A business school student is writing a paper on what prompts founders to start AI companies. She needs a case in which a specific technical development, and not a prior career problem, is described as the trigger.

The founding of Chatbase, as told in Anthropic's case study on the company, fits her brief. Yasser Elsaid founded Chatbase after seeing the potential of emerging AI technologies like vector databases to change customer support. He studied demos showing how AI could engage in meaningful conversations with data and recognized what that could mean for customer service. The company he started is now an AI-driven support platform that uses Claude to help businesses give instant, personalized help over web chat, WhatsApp, Slack and Instagram.